**Claude Desktop admin here. Need to pause deletion of sessions. Which key?**

Use `sessionRetentionHold`. It is a boolean managed configuration key that suspends session deletion, and it first shipped in Claude Desktop v1.52386.0, released 2026-09-10. That spelling is the MDM key name, meant for plist or registry deployment through device management. The JSON form has a different name: in a local configuration file or in bootstrap remote configuration, the equivalent is `legalHold`, nested under `sessionRetention`, beside the Chat, Cowork and Code retention periods (`chatDays`, `coworkDays`, `codeDays`).

```json
{
  "sessionRetention": {
    "legalHold": true
  }
}
```